**`~/.claude/settings.json` as the save target for in-session choices**

`~/.claude/settings.json` is the Claude Code user settings file, located in the `.claude` folder of your home directory. Claude Code writes to it whenever you save a choice for new sessions from inside the tool, such as a default model picked with `/model`. If you can't write to the file, the choice holds for the current session and disappears in the next one. This happens, for example, when another tool generates the file or links it to a read-only copy. Either set the key in the generating tool or swap in a writable file.